Structured outputs make a Claude response match a JSON schema that you send with the request. A JSON schema describes which fields the JSON may hold and what can go in each one. In an eval, this feature serves the LLM judge, the second model that checks whether an answer is right. The judge's decision on one answer is called its verdict, and a verdict is only useful if it comes back in a shape that your code can count.